**`bash` edits under `access: "read_only"`**

`bash`, running in a self-hosted Claude Managed Agents (beta) sandbox, meets no local block when it changes files of a memory store attached with `access: "read_only"`. The changed files exist only on the sandbox's disk. The SDK's `EnvironmentWorker` uploads nothing from a read-only store, so these edits never sync, and the next remote change overwrites them. The `write` and `edit` tools behave differently and refuse such changes outright.